**Amendment 2: index semantics**

Amendment 2 of the run1-toml difference report, in Anthropic's code-migration-kit-with-claude-code repository, addressed a language difference: Python sequence indexing raises IndexError out of bounds, while JavaScript returns `undefined`. It proposed a rule for rulebook section S2, which holds Python-to-TypeScript mappings. Any translated index or `.at()` access whose Python counterpart can raise would have to replicate the throw with an explicit bounds check or carry a marker. Under the existing rules, Translation A, the rulebook-guided port of toml 0.10.2's `encoder.py`, had shipped this result with zero flags:

```
"01xundefined"
```